A former team member who never signed out can find that Claude Code won't launch on their computer, and the fix is to run `claude auth logout` or sign in to their own account. Their sign-in was revoked by Anthropic, so new sessions no longer use the organization's provider or gateway, although one left running may go on using it until they exit. All of this follows from an administrator removing the developer from the Enterprise Admin Console organization.